Terminology questions at a translation agency go to an agent running on Managed Agents. The developer intends to paste glossary entries into the opening user message and then read references from the agent's replies, copying a design that worked in an earlier Messages API project.

Two parts of that plan don't carry over. Citable entries are `search_result` content blocks, and Managed Agents accepts them only in tool results, whereas the Messages API takes them in a tool result or directly in a user message. The glossary lookup has to be a tool that returns the blocks. Also, `agent.message` events don't include citations, so the interface can't read references from them.

Set `citations.enabled` to `true` in each block the tool returns:

```json
{
  "type": "search_result",
  "source": "kb://glossary-fr-17",
  "title": "French Glossary: Shipping Terms",
  "content": [{ "type": "text", "text": "Translate 'colis' as 'parcel'." }],
  "citations": { "enabled": true }
}
```